The Version Drift page is a troubleshooting document for the Flutter Zoom Video SDK. It belongs to the partner-built Zoom plugin for Claude in the GitHub repository anthropics/knowledge-work-plugins. Its warning is one sentence long: "Flutter wrapper, native SDKs, and docs can drift independently." Three things are named there, the Flutter wrapper, the native SDKs and the documentation, and each can change without the other two changing in step.